**Labeling origins correctly in an audit report**

A report on Claude's Slack settings might have one label for "chosen organization-wide in claude.ai" and another for "built-in, because no level sets it". Merging them under a single "default" label hides a real difference. In the `sources` object that the Claude Tag API returns for a channel, the first case carries the type `slack_default` and the second carries the type `default`. Match the full string when mapping types to labels. The Claude Tag API is in beta and is available only to Claude Enterprise organizations.